Anthropic's recommended export prompt is the message you send to your current AI service before importing memory into Claude. It is written to gather all of your context in one chat. The prompt asks the service to list every stored memory and any context learned from past conversations in a single code block, with each entry formatted as `[date saved, if available] - memory content`. It says to preserve your words verbatim where possible and not to summarize, group, or omit entries. After the code block, the service is asked to confirm whether the set is complete or any remain.